Noor's cleanup tool prints only "request failed: 403" when an attempt to turn off a federation rule for a workspace goes wrong, which leaves the on-call engineer guessing. She wants the tool to report something more precise.

The Claude API puts a specific code in the response body at `error.details.error_code`. For the Remove Federation Rule Workspace endpoint (`DELETE /v1/organizations/federation_rules/{federation_rule_id}/workspaces/{workspace_id}`), one such code is listed: `sandbox_egress_restricted`, which comes with HTTP status 403. Noor changes the tool to parse the body, read that field and print the code next to the status.

Her handler keeps a fallback branch too, because this method, like any other Claude API method, can also return the general HTTP errors. The call itself needs an OAuth access token with the `org:admin` scope; Admin API keys are not accepted.